**When Claude can't open or save an arbitrary file on the device**

Asking Claude to read or write an arbitrary location on disk fails in one surface of Claude Desktop on third-party (3P). There, Claude works with the conversation's uploads, its scratch directory, and the memory in use. Its own transcript and saved tool results are read-only, and live artifacts, designs, and slide decks change only through artifact tools. Project folders are readable, and so are the user's earlier chats and tasks from version 19.56994.0. The surface with these boundaries is Chat, which is meant for quick questions and drafting.